Late on a Friday, Arjun hand-edited a configuration file to tighten the limits on his coding assistant in a mobile app project. His next session refused to open and showed a notice pointing at a file. He considered reinstalling the app.

The file is what needs attention. Claude Desktop v20.24353.0 (2027-01-05) changed Code sessions to not start when a settings file that turns the sandbox on has a mistake that could hide the sandbox's limits. A missing comma is one such mistake. The condition has two parts: the file enables the sandbox, and the error could conceal the limits that it sets.

Arjun should open the file that the notice names, find the mistake, such as a comma dropped between two entries during his edit, and correct it before starting the Code session again.